A computer science student named Hana copied a sample login system to learn from it. She requests a password reset for a registered address, gets a success message, and waits for an email that never arrives.

The cause is in the sample `auth_system.py` from the appendix of Anthropic's guide "Scaling agentic coding across your organization". Its email method does nothing:

```python
def _send_reset_email(self, email: str, reset_token: str):
    """Send password reset email"""
    # In production, implement actual email sending
    # For now, this is a placeholder
    pass
```

The `request_password_reset` method generates a reset token, calls `_send_reset_email`, and returns "Reset instructions sent". Since the body of `_send_reset_email` is only `pass`, no message goes out. The comment says real sending is to be implemented in production, so Hana has to write that part herself.